`config.type` and `config.networking.type` share a field name but sit at different levels of a Claude Managed Agents (beta) environment, the reusable template for session containers. The outer one says where tools run: `"cloud"` or `"self_hosted"`. The inner one sets the network policy, such as `"limited"`. Both appear in this TypeScript fragment of a create call:

```ts
config: {
  type: "cloud",
  networking: { type: "limited" },
},
```

With `"self_hosted"` as the outer value, the network policy does not apply.